**Q: One Zoom page tells me to use an "API key", another says "SDK key", and a third mentions "Build platform credentials". I assume those are three separate credentials and I have to work out which one Scribe wants?**

For Scribe implementation, you can treat them as one thing. The Scribe skill in the partner-built Zoom plugin (`anthropics/knowledge-work-plugins`) says Zoom's docs currently use inconsistent labels across the AI Services pages: `API key` / `API secret`, `SDK key` / `SDK secret`, and `Build platform credentials`. Its advice is to read all of these as the Build-platform JWT issuer/secret pair, meaning the identifier and secret used to sign Scribe requests. The skill adds one caution: verify the exact labels in the current portal UI before shipping.